On Monday morning, Tomasz, a game developer, opens Claude Code and asks it to refactor a shader loader. It worked on Friday, but now every request fails with the same line:

```text
Not signed in to the Cloud gateway — run /login.
```

Over the weekend his studio's IT team rolled out managed settings, the policy an administrator applies to a machine, that require the Claude apps gateway sign-in. Claude Code fails model requests with this message when that requirement is in place and the session has no gateway sign-in. Not having run `/login` since the policy arrived is one way to end up there.

Tomasz fixes it inside Claude Code by running `/login` and completing the sign-in on the **Cloud gateway** screen.